Diego tidied his Claude Code setup and deleted a server entry he thought was unused. When he resumed an earlier session, the data import he had started there showed this in `/tasks`:

```
server '<name>' is not configured in this session; the task may still be running on it
```

The import is an MCP task, a long Model Context Protocol tool call that runs on the MCP server, and Claude Code can't reach it because the session has no server by that name. If the server is a claude.ai connector that is still loading, waiting for it is enough. Otherwise, as in Diego's case, he restores the server under the same name it had before and then resumes the session again. This is one of the configuration messages, which stay on the `/tasks` entry even after contact returns.